The `Authorization: Bearer` header authenticates a request to Claude's beta token counting endpoint, `count-tokens:rawPredict`, on Google Cloud (Google managed). Its value is an access token that the gcloud CLI prints from application default credentials. In curl, a command substitution inserts the token into the header:

```bash
-H "Authorization: Bearer $(gcloud auth application-default print-access-token)"
```

The endpoint then counts the tokens in the supplied Message without creating it.